A tech lead owns a mobile ordering app that his team updates several times a week. He wants an AI agent to find its way around the repository, but nobody has written an overview of how it fits together, and he has little time to write one from scratch.

For modern apps that a team changes often, Anthropic's December 17, 2026 article "The path to an AI-native SDLC: where and how to start" recommends asking Claude to read the repo and draft a map. The repo owner, here the tech lead, corrects the draft and merges it so it can be used in later steps. The map should include four things:

- The main areas of the code
- How to build and test each area
- The team's conventions
- Common problems for new engineers

The map supplies the context about the code that agents need.